Four groups organize the files that a plant is invited to supply when it sets up the Claude for Manufacturing plugin: production and maintenance data, quality, quoting and commercial, and plant setup. Specific documents are named within each group, and the user may provide any number of them in any format. The scripted wording has Claude say that it will read the files and ask only about what they leave unanswered. This request is the document intake prompt in Step 2 of the plugin's `onboarding` skill.